Choosing a travel eSIM involves finding the plans for a destination country, weighing what each costs against how much data it includes, and then buying one. An AI agent can assist with each of those steps: browsing by country, comparing prices and data allowances, and helping with the purchase. For plans from the eSIM store Saily, the agent does this through the Saily MCP server, offered as a plugin in the Claude marketplace.